**Q: Strange one: I gave my Claude Managed Agents coordinator `web_fetch` and careful citation rules, then put a worker on its roster. Shouldn't the worker pick all that up?**

No. A roster entry in Claude Managed Agents (beta) is only a reference to another agent, and nothing from the coordinator's configuration flows through it. The worker runs on the `model`, `system` and `tools` it was given in its own `client.beta.agents.create` call, so the citation rules and `web_fetch` belong in the worker's definition.

Billing follows the same logic. The worker's tokens are charged at its own model's rates, so a Claude Haiku 5.5 worker under a Claude Opus 5.6 coordinator is billed as Haiku. That is the reason a smaller worker model lowers cost.